**An optional header that a tunnel token request still needs**

A request for a tunnel's connector token on the Claude API must send `mcp-tunnels-2026-06-22` in the `anthropic-beta` header, even though that header's type is an optional array of `AnthropicBeta`. The requirement comes from the Tunnels API, a research preview that can change with no deprecation period. Two further headers, `anthropic-version` and `anthropic-workspace-id`, are each an optional string. These three make up the header list of Reveal Tunnel Token, `POST /v1/tunnels/{tunnel_id}/reveal_token`.